**One figure may be rough, the other must be timed**

Two items in the budget for iterating on a Claude API app against an eval are handled in opposite ways. How long a pass takes has to be observed: run it end to end, time it, and scale from there. The model turns that analyze each round need only an approximate sum, since they usually cost little beside the eval. The first item is the pass's wall-clock time, and the second is the hill-climb's allowance for per-round analysis turns.